Missing a cheaper configuration on a higher Claude tier is a risk that a tightly funded migration can knowingly take. Checking for that tier cost inversion uses eval runs, and a project limited to one or two model and effort pairings has little room for it. When such a budget coincides with a round-0 diagnostic that reads "exception class", the migration can test the same-tier successor of its current model at low effort directly. Both conditions are required for this direct entry at the same-tier successor.